Before sharing a plugin catalog with his students, a bootcamp instructor named Felix wants to check it for mistakes. He saved his draft as `catalog-draft.json`, and he wants Claude Code to check it as a catalog and not as a single plugin's description.

The command for the job is `claude plugin validate <path>`. The path can be the marketplace root, which is the directory containing `.claude-plugin/`, or the marketplace file itself.

```bash
claude plugin validate ./course-marketplace
claude plugin validate ./course-marketplace/.claude-plugin/marketplace.json
```

The filename matters. To have Claude Code validate a file as a marketplace and not as a plugin manifest, it must be named `marketplace.json`. Felix should rename his draft and save it at `.claude-plugin/marketplace.json` in the marketplace's directory, then run either command above.